**`tab_id` on `navigate` and `read_console`**

`tab_id` is a field of both `BrowserNavigateInput` and `BrowserReadConsoleInput`, the input types for the `navigate` and `read_console` tools in the Claude Messages API's browser toolset. It names the tab to act on and is typed as an optional string or null. When the field is omitted, the tool defaults to the active tab. This `navigate` input has no `tab_id`, so it goes forward in the active tab's history:

```json
{"url": "forward"}
```